# Decision guide: which Claude Code resume error is this?

Three messages can end an attempt to resume a saved session. The wording shows whether the session's transcript was missing or unreadable.

**`Couldn't resume the session.`** You picked a session in the `claude --resume` picker, and Claude Code could not read or process its transcript. It exits with code 1, because continuing would mean working from a partially loaded state. Before v2.1.216 this failure left the `Resuming conversation…` spinner running indefinitely.

- Retry with the ID shown in the message: `claude --resume <session-id>`.
- On a version earlier than v2.1.285, if the retry fails identically, run `claude update` and resume again. Those versions fail on a transcript entry they can't read.
- If the retry still fails, run `claude` for a new session.

**`No conversation found with session ID: <session-id>`** You supplied an ID and no saved transcript matched it. The exit code is 1. For an interactive session, run `claude --resume`, press `Ctrl+A` so the picker covers every project on the machine, and choose the session there. Sessions from `claude -p` or the Agent SDK aren't listed in the picker, so re-check their ID against the `session_id` the original run printed.

**`Windows reported an error (EBADF) when Claude Code read this session's transcript file`** The file opened, but the read failed. Software that intercepts file reads, such as security, encryption or endpoint-management tools, may be responsible. Both `claude --resume` and `claude -p` exit with code 1 here, while `/resume` inside a session keeps your current session running.